A horoscope newsletter's generator has run untouched for years, and its maintainer plans to finish the `anthropic` Python SDK upgrade from 0.x to 1.x with a find-and-replace list. Two constants used to mark who is speaking in the prompt string leave blank cells in that list.

Those constants are `anthropic.HUMAN_PROMPT` and `anthropic.AI_PROMPT`. Version 1.x removed them and offers no replacement, unlike the other removed names (`BetaBase64PDFBlockParam`, for instance, became `BetaRequestDocumentBlockParam`). A rename cannot repair code that uses them; the Text Completions code around them has to be reworked.

The model deserves a look at the same time. Code still on Text Completions usually pins a retired model such as `claude-2.x` or `claude-instant-*`, which returns a 404 whatever the SDK version. A model that is still served can stay; otherwise `claude-opus-5-6` gets the code running, and the old prompts then need validating against it.